A 429 `rate_limit_error` is the response the Claude API sends when a caller goes over a per-minute rate limit. Three such limits can trigger it: requests per minute (RPM), input tokens per minute (ITPM), and output tokens per minute (OTPM). Exceeding any one of the three is enough. This kind of 429 is retryable, which separates it from the 429 the API returns for a monthly spend cap.